**Q: I'm new to IT support. A colleague's Outlook had a problem while Claude for M365 was running, and I was told to "check the logs." Which log, and what do I search for?**

Use Event Viewer, the Windows tool that separates a crash from a hang. Open Event Viewer, select Windows Logs, then select Application.

Look near the time of the problem for events from the program file of the Office app involved:

- `EXCEL.EXE` for Excel
- `POWERPNT.EXE` for PowerPoint
- `WINWORD.EXE` for Word
- `OUTLOOK.EXE` for Outlook

In your case, that means `OUTLOOK.EXE`. Event 1000 indicates a crash and event 1002 indicates a hang. Ask your colleague for the time before you start, and remember that this record exists on Windows only.